**Claude Fable 5.1 with Dreams: supported, and is it production status yet?**

*Short version please. Also curious about Sonnet.*

Supported, yes. On October 1, 2026, Dreams added support for three models: Claude Opus 5.5, Claude Fable 5.1, and Claude Sonnet 5.5. That answers the Sonnet question as well, provided you mean version 5.5 (`claude-sonnet-5-5`). On status, the update listed Dreams as a research preview. It extended the list of supported models and did not announce a move out of preview, so factor the research preview label into any plan that depends on Dreams with these models.